**Who writes the summary, my server or Anthropic's?**

*A teammate mentioned "compaction" for our tutoring chatbot. I assumed it meant a library that runs in our backend and shortens old messages. Is that right?*

It isn't a library in your backend. Compaction is a Claude API feature in which Claude itself writes a summary on the server, and that summary takes the place of the conversation's older turns. You don't need to build summarization code. For your tutoring bot, the early part of a long session would be carried forward as a summary instead of as the original exchanges. The feature comes in two kinds, compaction on demand and compaction at a token threshold, and both are in beta.